**I've been reading through the Claude browser tool types for a while now, and my impression is that the tab-listing tool returns nothing but IDs. Have I got that right?**

It covers more than IDs. The `list_tabs` tool in the Claude Messages API's browser toolset lists all open tabs, and for each one it gives three things: the tab's `tab_id`, its title, and its URL. The input type is `BrowserListTabsInput`. The `tab_id` is the identifier that other browser tools accept when they need a specific tab; `close_tab`, for example, closes the tab with the given `tab_id`.